Claude Enterprise and Claude Console organizations hold different things. A Claude Enterprise organization, for Claude apps such as claude.ai, has members, chats, projects, and files. A Claude Console organization, for the Claude API, has members, service accounts, Developer API keys, and workspaces. Its files, batches, and limits sit inside those workspaces: the default workspace has all three, and other workspaces have them along with members.